Mei leads a small team building question answering over product manuals. Her list of complaints about their prototype loader is long: it is slow, it resends whole manuals, nobody knows what it costs, and its results vanish on restart. The Python class `ContextualVectorDB` in the Claude Cookbook guide "Enhancing RAG with Contextual Retrieval" (September 13, 2024) is a useful model, since it has Claude describe each chunk before embedding and has four key features that match her list.

- **Parallel processing:** `ThreadPoolExecutor` contextualizes several chunks at once, with a configurable thread count.
- **Automatic prompt caching:** chunks are processed document by document to maximize cache hits.
- **Token tracking:** the class monitors cache performance and calculates cost savings.
- **Persistent storage:** embeddings and contextualized metadata are both saved to disk.

Mei can adapt the class and set the thread count through the `parallel_threads` argument of `load_data`.